Claude Opus 4.7, Claude Opus 4.8 and Claude Opus 5 were each run at `high` effort on Terminal-Bench 3, where tests check an agent's solo work on a written task. They solved 7%, 15% and 41% of tasks, at $183 USD, $63 USD and $28 USD per solved task respectively. In work like this, which older Claude models mostly fail, the pass rate decides what an upgrade saves. Where older models already solve most tasks, the cost of each attempt decides it.